**MongoDB is a database company as far as I know. Why does my lead keep telling me to log in to Atlas before I can try `voyage-4`?**

Voyage AI is a MongoDB offering ("Voyage AI by MongoDB"), and access to its models begins with a model API key that you create in MongoDB Atlas. The clicks are:

1. Sign up for an Atlas account, or log in if you have one.
2. Inside your Atlas project, pick **AI Model APIs** in the navigation bar.
3. Click **Create model API key**.
4. Name the key, then click **Create**.

For convenience, store the result in an environment variable:

```bash
export VOYAGE_API_KEY="<your model API key>"
```

With that key you can request embeddings through the `voyageai` Python package or over HTTP.